**Upgrading Claude models this week. Plan: change the model name, leave `output_config.effort` at `high` as before. Any catch?**

Yes, two. Default effort isn't the same across Claude models, and the token allocation behind a given level can change from one model to another, so `high` on the new model may spend differently from `high` on the old one. Don't carry the level over. Look up the new model's own default and start a fresh sweep from there, reusing your sample tasks and outcome check to compare cost and pass rate at each level. Confirm that the new model exposes effort, and include only levels it accepts with your `thinking` setting, since some settings reject the top levels with a 400.